**Question:** Error text below, from the Claude Compliance API. Is the "Did you mean" part telling me the real name?

```text
Unknown query parameter: 'created_at[gte]'. Did you mean 'created_at.gte'?
```

**Answer:** Yes. The endpoint doesn't define `created_at[gte]`, and the Compliance API rejects any query parameter that an endpoint doesn't define; it does not ignore it. The response is a 400 `invalid_request_error` that names the offending parameter. When the name is a near miss, the message also suggests the defined one. Brackets written in place of a dot, as in your request, count as a near miss, and so does an array filter that lacks its `[]` suffix. Rename the parameter to `created_at.gte` and resend.